The Consensus connector for Claude can ground written work in citable sources. Its Claude marketplace listing names three kinds of output for this: summaries, literature reviews, and evidence tables. Each paper comes with a link on consensus.app. Consensus itself is described as connecting Claude to peer-reviewed scientific literature.